Python code written for Claude Models on Google Cloud (Google managed) hands a project ID and region to its client, as in this example for the global endpoint:

```python
from anthropic import AnthropicVertex

project_id = "MY_PROJECT_ID"
region = "global"

client = AnthropicVertex(project_id=project_id, region=region)
```

After a move to Claude Models on Google Cloud (Anthropic managed), the project and workspace ID come from environment variables that you set beforehand, and the constructor call is empty. The class that works this way is `AnthropicGoogleCloud`:

```python
from anthropic import AnthropicGoogleCloud

client = AnthropicGoogleCloud()
```